Claude Tag can report which connections a Slack channel has. A connection links the channel to an outside source, such as Google Drive, Notion or Confluence, so that Claude can search it. Post this message in the channel:

```text
@Claude what can you access from this channel?
```

When the channel turns out to be missing a connection, an admin can add it.